Sign-in finally works in Grace's data-analysis assistant: the identity provider hands back an access token. Yet the tool call that triggered the sign-in never completes, because her code stores the token and then does nothing more.

The last leg of the example authorization flow in the Model Context Protocol (MCP) specification, version 2026-07-28, is what she is missing. With the access token from the authorization server in hand, the MCP client turns back to the MCP server and sends its MCP request, this time with the token. The MCP server returns the MCP response. From there, MCP communication between client and server continues with the valid token. Grace should have her assistant send the request to the MCP server with the token once it arrives, and keep using that token for the ongoing exchange while it is valid.